Scheduled tasks in Claude Cowork let a person describe a piece of recurring work one time and have Claude deliver it on a schedule from then on. A morning briefing and a Friday report are typical examples. The person can also run a scheduled task on demand, outside its regular timing. Because scheduled tasks can run in the cloud, they keep going even when the person's computer is off.